The handover step of the `/claude-api build-eval` workflow, which builds an eval for a Claude-powered application, leaves the user with four things: an input set they have reviewed, a grading method they have validated, a runnable script, and a baseline number. That baseline is measured by a full run against the model the user cares about. When the earlier pilot run already covered the whole input set, its results can be reused instead of running everything again.